**Q: Am I right that the setup interview in Anthropic's Small Business plugin can be cut short if the owner is rushed?**

Yes, within a limit. The smb-onboard skill, which runs setup for the plugin, normally has Claude ask five interview questions one at a time. If the owner signals that they are in a hurry, the skill lets Claude compress the interview to three: industry, headaches and tools. Its gotchas file is firm that those three must never be skipped. An owner who mentions having only a few minutes would therefore still be asked what kind of business they run, what their top headaches are and what tools they use. The shortening depends on the owner's signal of being in a hurry.